**I'm nervous about this one! A session in our claude.ai project saved a bunch of scripts to my desktop. If our admin deletes the project through the Compliance API, do I lose them?**

You keep them. For a project in the new projects experience, the Delete project endpoint does not remove files that the project's sessions left on users' computers. Files that sessions left on self-hosted runners stay in place too. What your admin's call deletes is the project with its remote sessions, its attachments and the memory Claude keeps for it, so anything you need from the sessions or attachments should be exported first. The Compliance API endpoints involved are available only to Claude Enterprise organizations.